**A 421 response from srt's proxy**

Status 421 is what the Anthropic Sandbox Runtime (srt) can return when a request is sent to one host and port while its Host header, TLS server name or absolute-form authority names something else. The check runs ahead of `filterRequest`, the callback that library consumers use to judge requests, so that callback never sees such a request, and srt logs the refusal among its violations. This behaviour comes from the option `network.requireHostMatch`.